**Claude Tag: "This conversation is too long for me to process"**

"This conversation is too long for me to process and I couldn't finish this turn — please start a new thread to continue." is a message that Claude Tag posts in a Slack thread. It means the thread has grown past what one session can hold. The condition is permanent: the thread stays too long forever, so mentioning `@Claude` again to retry in the same thread can't work. The work has to continue in a new thread.